When is it safe to write a turn into your local transcript? For a message thread managed without the SDK helper (beta `message-threads-2026-08-12`, where the Claude Messages API keeps a conversation for a short time), the answer is after Claude's reply has arrived and is not a refusal. Failed turns then leave no trace. Record your new messages first and the assistant message second, here in Python:

```python
history.extend(new_messages)  # record the turn only once it succeeded
history.append({"role": "assistant", "content": reply.content})
previous_id = reply.id
```

The next continue request sends that saved id as `previous_message_id`.